**Filling out the access form for workload authorization grants. Anything worth mentioning if we run an IdP?**

Yes: state which identity provider you use. Workload authorization grants are a beta feature of Claude Managed Agents that lets an agent call an OAuth-protected MCP server as itself, and organizations get them by request at https://claude.com/form/workload-authorization-grants. Using an identity provider to control which agents get access is also in beta, and the way to obtain integration details is to mention your provider when you request access. If you want the provider to decide which of your agents are allowed in, include its name in that request.